**Keeping people signed in to a tunneled connector**

*Before rollout: anything in Tunnel OAuth configuration that helps our Claude Enterprise members stay connected to an MCP server behind a tunnel?*

Look at the authorization server's metadata. If it lists `offline_access`, include that scope in **Requested scopes** so that members stay connected.

The field holds the scopes that Claude requests at sign-in, separated by spaces:

```text
openid docs:read docs:write offline_access
```

Two limits apply. With dynamic client registration, each scope in the field has to be among those that Claude registers from the MCP server, and otherwise you need your own OAuth client. The values are also fixed after an Owner adds the connector, so adding the scope later means removing the connector and adding it again.